Three trust-policy conditions, all using `StringEquals`, decide which GitHub jobs may assume the AWS role for a Claude Security scan on Amazon Bedrock. `token.actions.githubusercontent.com:aud` must equal `sts.amazonaws.com`. `token.actions.githubusercontent.com:repository_id` must equal the repository's numeric ID. `token.actions.githubusercontent.com:sub` must match a full OIDC subject: the repository's subject prefix followed by `:pull_request`, or by `:ref:refs/heads/<branch>` for each branch that a scheduled or manual scan uses. The role trusts the GitHub OIDC provider, serves the Claude Security GitHub Action's job alone, and its ARN goes in the variable `AWS_ROLE_TO_ASSUME`.